At a company with a customer feedback dashboard, an operator stopped an unwanted background job in one session. Later, a new job showed up in the same session, and he had to stop that one too.

This can happen with dynamic workflows, a beta feature of self-hosted Claude Managed Agents. An agent writes a script that starts many agents, and the server executes it as a workflow run. Ending a run, whether with `end-run <session-id> <run-id>` or `end-run <session-id> --all`, doesn't prevent the session's agent from starting another one.

Archiving the session prevents further runs from it. The order matters: first save any files needed from the session, and then archive it.